A seller who asks for outreach to a person or company may receive a question back and no drafts. That is the intended result when two lookups both turn up little: Common Room's data on the target first, then web search. The seller then sees only what was actually found and a statement of what is missing, and is asked to supply context from earlier conversations or a reason to make contact now. Claude is given this rule by the compose-outreach skill in the partner-built Common Room plugin, published in the anthropics/knowledge-work-plugins GitHub repository.